**I assumed that anything our bootstrap server sends to Claude Desktop applies silently. Why do the gateway settings need the user's approval?**

That assumption doesn't hold for consent-required keys. In Claude Desktop on third-party (3P), both `inferenceGatewayBaseUrl` (the LLM gateway's URL) and `inferenceGatewayOidc` (the deprecated identity provider settings for gateway sign-in) carry that label. A value that a bootstrap server delivers for either key applies only after the user approves it.

There is an exception when machine-scoped device management set the bootstrap server's address, and the `trustBootstrapDelivery` key overrides the default behavior. Values that come from an MDM profile, the local configuration file or the Enterprise Admin Console need no approval at all.